In a weather-station analysis tool, Claude runs code that writes a cleaned readings file, and the next question should build on that file. The Go developer was planning to have it regenerated each turn. The Claude Messages API can keep files across requests when the code execution container's id is passed back. With no Agent Skills in use, the Go SDK's way is the `OfString` variant of the `Container` union, which is non-beta on `client.Messages.New`.

```go
if response.Container.ID != "" {
    next.Container = anthropic.MessageCreateParamsContainerUnion{
        OfString: anthropic.String(response.Container.ID),
    }
}
```

Here `response` is the earlier reply and `next` is the follow-up `anthropic.MessageNewParams`. The same variant serves a `pause_turn` continuation. Should the tool later load skills, the id moves to the other variant: `OfContainers` carries it as `ID`, next to the same `Skills`.